About a minute is the time to allow after changing what Inference hooks (Claude Enterprise) inspect, because the new setting has to reach every Anthropic server. That wait covers any switch or value that determines what goes to your AI security server, for example **Largest file size (MB)** in the beta file checks or **Validate tool calls**. It also covers starting or stopping all checks through **Enforce verdicts**, where a request that is already underway finishes under the previous setting.